# Worked example: versions and updates in a Zoom Video SDK Linux app

Suppose a developer maintains a Zoom Video SDK app on Linux that runs on a wrapper platform. After an update the app behaves inconsistently. The developer turns to the Video SDK Linux preflight runbook in the partner-built Zoom plugin from Anthropic's knowledge-work-plugins repository.

**Reading the symptom.** The runbook's fast decision tree has three branches. A join that fails immediately suggests an invalid or expired token or a session field mismatch, but this app joins. Stuck media state suggests a listener binding/order issue or a permission/device problem, but media is not stuck. The third branch fits: inconsistent behavior after an update points to a wrapper/native SDK version mismatch. The developer compares the two versions.

**Preparing the next deployment.** Two instructions in the runbook concern versions. One says to re-check SDK version compatibility before deployment updates. The other warns that SDK and API names can drift by version, so current names should be validated against the docs or raw-docs before release. The developer checks the names in the app against https://developers.zoom.us/docs/video-sdk/linux/ and the repo folder `raw-docs/developers.zoom.us/docs/video-sdk/linux/`.

**Reviewing the exit path.** The compatibility check shares a heading with the runbook's cleanup rules, so the developer reviews those too. The app should leave or end the session and release helper/client resources. It should also remove its listeners, so that callbacks are not duplicated when it rejoins.